During long refactoring sessions, Hana, a data engineer, loses track of which model she is using and how full the conversation's context has become. She wants both visible under the Claude Code prompt.

A status line does this. Claude Code's `statusLine` setting runs a command and renders its output below the prompt. This value, placed in a settings file such as `~/.claude/settings.json`, prints the model name and context usage, and `padding` adds two characters of horizontal spacing:

```json
{
  "statusLine": {
    "type": "command",
    "command": "jq -r '\"[\\(.model.display_name)] \\(.context_window.used_percentage // 0)% context\"'",
    "padding": 2
  }
}
```

The command needs `jq` installed and runs in a shell; PowerShell and Git Bash have their own equivalents. Hana's value won't run if `allowManagedHooksOnly` is on, or if `disableAllHooks` is set outside managed settings, because then only the managed value runs.